Scott Burns, President and CEO of Montgomery County Food Bank in Texas, built a donor thank-you skill in Claude for Outlook, according to the food bank's Claude customer case study. He entered three details: the donor's name, the gift amount and the first gift date. Claude drafted a personalized message in about a minute, and Burns read it once and sent it.